**Hundreds of inline messages in our test fixtures. Must I rewrite them with the new role types?**

Half Python, half TypeScript, both moving to the Anthropic SDKs where `MessageParam` became a union with one type per role.

**Answer:** Leave them. A literal that spells out its role needs no edit. This works unchanged in the Python SDK v2:

```python
history: list[MessageParam] = [{"role": "user", "content": "Hello"}]
```

This literal type-checks as before in the TypeScript SDK v1:

```typescript
{ role: "user", content: "Hello, Claude" }
```

The Python example also shows that `MessageParam` still works in annotations, and so does `BetaMessageParam`. Spend your time on other patterns, such as Python code that calls `MessageParam(...)` or subclasses it, since both now raise a `TypeError`.